**Looking up a removed user's history**

Someone removed from an organization vanishes at once from its user listing in the Claude Compliance API, yet what they did can still be found. Query the Activity Feed with their unchanged `user_...` ID in the `actor_ids[]` filter, and historical activity is available throughout the retention window. The absence from the listing is expected behavior of List organization users, which reports active members and no one else.